**How to plan a 700,000-request backfill with Claude Message Batches**

Suppose an organization on the Scale tier must summarize 700,000 archived articles, one request each.

**Step 1: Pick the API.** On the Messages API, ramp limits cap how fast token usage on a model can grow, so a bulk job there has to start slowly and space its requests evenly. The Message Batches API is exempt from ramp limits and has rate limits of its own.

**Step 2: Cut the work into batches.** Each article becomes one batch request, a single part of a Message Batch. The ceiling per batch is 100,000 requests, and it stays at that number on Start, Build, and Scale. The backfill needs seven batches or more.

**Step 3: Check the processing queue.** Scale permits 500,000 batch requests in the queue simultaneously, which is five full batches if nothing else is queued. The same check on Build would use 300,000, and on Start 200,000.

**Step 4: Submit the remainder as room opens.** A batch request stops counting when the model has successfully processed it. The sixth full batch fits after 100,000 requests have cleared, and the seventh after 200,000.

**Step 5: Ask for more only if waves are too slow.** Limits above Scale go through the Claude Console's Rate limits page (`platform.claude.com/spending/rate-limits`), where the organization contacts sales. On Claude Platform on AWS and on Claude Models on Google Cloud (Anthropic managed), look for **Request higher limits** on that page and use it if it is shown.